A front-end developer has inherited a charity's website from someone who left few notes. The content lives in Sanity, and she must learn how it is structured before changing that structure to hold volunteer profiles. She would like to do the exploring from Claude.

In this setting the definition of the content's structure is called a schema, and the Sanity connector for Claude includes three schema tools:

```
deploy_schema
get_schema
list_workspace_schemas
```

Going by their names, list_workspace_schemas lists the schemas of a workspace, get_schema fetches a schema, and deploy_schema deploys one. The first two suit her exploring, and the third suits the change. The connector's Claude marketplace listing also names schemas, along with content and configuration, among the things that can be set up for entirely new projects by chatting with Claude.